**Proxy wants a username and password. Where do they go for Claude Code?**

They go inside the proxy URL. When a proxy requires basic authentication, Claude Code takes the credentials from the address itself, placed ahead of the host name:

```bash
export HTTPS_PROXY=http://username:password@proxy.example.com:8080
```

Replace `username`, `password`, the host, and the port with your own values, and export the variable before launching Claude Code. Avoid writing the real password into a script. Keep it in an environment variable or in secure credential storage instead. This URL format covers basic authentication; for a proxy that needs NTLM, Kerberos, or another advanced method, consider an LLM gateway service that supports it.